**Worked example: three candidates in the propose-detectors step**

Suppose the fraud-detection skill in Anthropic's anthropics/healthcare repository has finished a sweep, and its propose-detectors step is weighing three hypothetical candidate patterns.

**Candidate A** is a SQL join plus a threshold against a fee schedule. That is the shape a deterministic detector takes, proposed as a `scripts/dNN-*.js` stub. It passes the determinism gate, since a SQL predicate over corpus and reference tables fires it with no LLM. It passes the citation gate too, because a fee schedule is one of the accepted public references, along with NCCI, CFR and state policy. The stub is not worth review until it clears the false-positive gate, so its predicate runs against the corpus's clean claims. It returns zero hits and moves on to the remaining gates.

**Candidate B** has the same shape and an NCCI citation, but its predicate matches a single clean claim. One hit is enough, and the candidate is rejected.

**Candidate C** recurs often, yet each instance calls for judgment and no SQL predicate captures it. It suits an adjudicate-time check: a markdown file in `$CLAUDE_HEALTHCARE_DATA/fraud-detection/checks/`. The adjudicate and synthesize prompts read that directory, which lets checks build up for each payer with no code change. In `proposed-detectors.md`, Candidate C's entry describes the pattern, says which existing detector it sharpens (D2, D4, D7 or D13), and contains the text destined for `checks/<slug>.md`.